Up to 72 hours can pass between an administrator selecting "Deploy" and assigned users seeing the add-in, and a restart of PowerPoint may be necessary before it becomes visible. Once it arrives, Claude is located in the Home ribbon, and the first use involves signing in with Claude credentials. This is what to expect after a custom manifest deployment of Claude for PowerPoint, in which the administrator uploads a manifest XML file in the Microsoft 365 Admin Center.